**When a provider requires a client you register**

Some providers accept only an OAuth client that the organization has registered. For such a remote server in `managedMcpServers`, an administrator of Claude Desktop on 3P (third-party) copies the client ID from the identity provider's app registration into `oauth.clientId`. If the provider demands the secret too, the entry gains `clientSecret` and `authorizationServer`; otherwise both stay out. The configuration window names this option **Bring your own client**, mode `byo`, and writing the mode is optional.

```json
"oauth": { "clientId": "<client-id>" }
```